**Approving a first edit with Yes**

A small task such as "add a hello world function to the main file" makes a good first code change, and the request does not need a file path. The assistant works out which file is meant and displays what it is changing. If a confirmation appears before the edit is made, the user lets it proceed by choosing **Yes**. This sequence of finding the file, showing the change and possibly asking for approval is how Claude Code behaves in a terminal session.